**Getting real names into plugin reports**

Ingrid manages IT for an engineering consultancy. Her Claude Code telemetry shows plenty of plugin activity, but most rows have a placeholder or no name, and she has been matching them to plugins by asking around.

By default, Claude Code redacts or omits names for plugins that are neither built in nor from official-tier marketplaces. One environment variable restores them on some OpenTelemetry events:

```text
OTEL_LOG_TOOL_DETAILS=1
```

The variable belongs on the machines that export telemetry. A convenient place is the `env` block of the same managed settings that configure the exporter. With it set to `1`, the `plugin_loaded`, `plugin_installed`, and `skill_activated` events carry real names. The cost counter gains the real `plugin.name` too, though its `marketplace.name` stays absent for these plugins.